**The `WWW-Authenticate` header in MCP authorization**

In the Model Context Protocol (MCP, version 2026-07-28), `WWW-Authenticate` is the header on the `401 Unauthorized` response that an HTTP-based MCP server returns when a client sends a request without a valid token. The header can point to the Protected Resource Metadata (PRM, RFC 9728) document, which lists the authorization servers the MCP server trusts. It should also name the scopes needed to access the resource.

```http
HTTP/1.1 401 Unauthorized
WWW-Authenticate: Bearer resource_metadata="https://your-server.com/.well-known/oauth-protected-resource/mcp",
                         scope="mcp:tools"
```